A think-tank researcher wants to submit a column to a newspaper but has no topic. She has been posting short takes on LinkedIn over the past few weeks and wonders whether one of them could grow into a longer argument.

TechWolf's Content Studio plugin has a skill built for that move. `brainstorm-opinion` generates opinion piece ideas from recent LinkedIn posts, with recent meaning the last 30 days. It is used to find opinion topics, brainstorm article ideas, or cross-pollinate content between LinkedIn and opinion pieces. Her posts from the past few weeks fall inside that window, while a post from last spring would not. When she has chosen an idea, the plugin's separate `write-opinion` skill is the one for writing or developing the piece.